A CTO is asked by his board to show that an extra up-front step before AI coding is worth the time it takes. CodeRabbit's method for its Claude-based planning system offers a model, as Anthropic described on May 27, 2026. Because plans eventually produce code, CodeRabbit's eval harness, its infrastructure for evaluating planning output, could measure the resulting code in three ways: whether it worked, whether it contained extra scope, and how many tokens it took to get there. The team also ran the same task with and without the planning step. That comparison gave CodeRabbit a way to isolate the value of planning itself.